**Finding the enablement steps for your platform**

A team calling Claude Fable 5.2 through Google Cloud's Agent Platform or Amazon Bedrock should look to that platform's documentation to enable data retention, and the retained data remains inside the cloud provider's environment. A team calling it through the Claude API or Claude Platform on AWS has Anthropic handling the retained data. Both teams are meeting the 30-day requirement for Covered Models, a group that also includes Claude Fable 5.1 and 5, Claude Mythos 5.2, 5.1 and 5, and Claude Opus 5.6.